**Restricted pools in Claude Tag**

A restricted pool is a self-hosted runner pool that only some members may use. In Claude Tag, a runner pool is one kind of value for `environment_id`, the setting for where sessions run, and its ID starts with `ccpool_`. An organization owner moves a Slack channel or workspace onto a restricted pool, or off one, in claude.ai. The Claude Tag API, in beta for Claude Enterprise organizations only, refuses those moves.